**If my setup script errors out, the whole Claude Code cloud session refuses to start, so a session that's running means setup succeeded. Correct?**

That assumption is out of date. Claude Code 2.1.314 (October 30, 2026) changed cloud sessions started from the web, desktop and mobile apps so that they start even when a setup script exits with an error. Before that change, such a session failed to start. A running session launched from one of those apps therefore doesn't prove that your setup script finished cleanly, since the script may have exited with an error and the session started anyway.